# Operator briefing: runners and gateways in Claude Code 2.1.341

People who run Claude Code infrastructure gained new signals and one new setting in version 2.1.341, released December 9, 2026.

**Self-hosted runner observability.** The release added four things to the self-hosted runner:

- the `--health-host 127.0.0.1` option
- a `/readyz` page on the orchestrator
- metrics for refused model requests and for how sessions are released
- startup warnings for hooks that can't run and for host config that can't be read

Because the warnings appear at startup, a broken hook or unreadable host config can be spotted by reading the runner's output when it launches.

**Gateway startup.** A stale Claude Desktop option no longer blocks the gateway. Before 2.1.341, a `desktop` setting that Claude Desktop had removed kept the gateway from starting. The release replaced that failure with a warning and let the gateway start. Operators who treated a failed start as their signal for an obsolete `desktop` setting should watch for the warning.

**Headers on model requests.** For gateways that need a short-lived token, Claude Code 2.1.341 introduced `customHeadersHelper`. The setting holds a command, and that command adds HTTP headers to the requests that Claude Code sends to the model. Operators whose gateway expects such a token should point the setting at the command that produces the headers.